A support engineer, Dele, is reading logs from a Model Context Protocol (MCP) client. A user asked for a deleted document, and the server answered with `-32602`. Dele spent an hour checking the request format before realizing the document was simply gone.

That response is expected. In MCP, a missing resource currently returns the generic error code `-32602` (Invalid Params), so when this code follows a resource request, a missing resource is one cause to check.

The charter of the MCP Filesystems Working Group plans to define typed errors for resource operations. Its examples are not found, already exists, precondition failed and permission denied. The aim is that a client handles a failure the same way across servers. These typed errors are planned work and the charter assigns them no codes, so Dele's client still has to handle `-32602` for missing resources.